**Mature versus high-growth: which comparables multiple applies**

A high-growth company is compared with its peers on EV/Revenue, while a mature company is compared on EV/EBITDA. EV stands for enterprise value, and EBITDA for earnings before interest, taxes, depreciation and amortization. This pairing of company type and multiple is the standard written into Task 3 (Valuation Analysis) of the initiating-coverage skill in Anthropic's anthropics/financial-services repository, whose checklist item reads "Multiple selection appropriate (EV/EBITDA for mature, EV/Revenue for high-growth)".